A telemetry destination in the Claude API is an OpenTelemetry destination, represented by the `TelemetryDestination` object. It belongs to an organization and combines four things: an OTLP/HTTP endpoint, the request headers sent with every delivery to that endpoint, what the exported spans contain, and which workspaces it covers. Spans from a given workspace are delivered to every destination that is both enabled and covers that workspace.